In a monorepo, Mei keeps naming conventions for the payments package in a CLAUDE.md inside that package's folder. Claude Code followed them all afternoon, but after the long conversation was summarized, Claude's next suggestion ignored them.

The cause is how Claude Code loads such files. A subdirectory's CLAUDE.md, a subdirectory's `.claude/rules/` files and rules with `paths:` frontmatter (path-scoped rules) load into the conversation history on demand. Compaction summarizes that history to fit the context window, so it can summarize these instructions away with everything else. Afterward, Claude Code reloads them only on demand.

The project-root CLAUDE.md and unscoped rules behave differently, since they are reloaded from disk after compaction. If Mei needs the conventions to persist, she moves them to the project-root CLAUDE.md, or to the project-root `.claude/rules/` without `paths:` frontmatter.